Which Claude API failures are worth sending a second time? Errors such as 400, 401, 402, 403, 404 and 413 are not retryable. Retrying is the right response when there were too many requests, when Anthropic had a service issue, or when the API was temporarily overloaded. Those conditions arrive as `rate_limit_error` (429), `api_error` (500) and `overloaded_error` (529). Watch for a 429 triggered by the monthly spend cap of the usage tier: repeating that request keeps failing until access resumes.